Short prompts and long answers define the workload at a houseplant-care app, where Claude expands a species name into a full care article. The developer doubts that a bulk discount would help, guessing that it covers only the text sent in.

The Message Batches API, which processes large volumes of Messages requests asynchronously, takes 50 percent off all usage compared with standard API prices. The discount covers input tokens, output tokens, and any special tokens, so an output-heavy job like this one has its article text discounted along with its prompts.

The trade is waiting. Most batches finish in less than 1 hour, though processing might take up to 24 hours. Care articles that publish next week can wait that long, so the developer gathers the requests and submits them as a Message Batch.